**Claude for Word: summarizing counterparty redlines**

Claude for Word, the Microsoft Word add-in for Pro, Max, Team, and Enterprise plans, can summarize counterparty redlines, meaning the tracked changes that the other side made before returning a document. Claude reads those revisions and reports what was changed. The user can also ask it to group the changes by severity or to flag the ones worth pushing back on, for example with "Which of these redlines are dealbreakers?"